**Counting the remote sessions in a coordinated project**

Remote sessions take the place of chats in claude.ai's new projects experience, the project style in which Claude coordinates related work and starts a thread per task. A Claude Enterprise reviewer who wants to know how many sessions such a project contains can get the number from the Compliance API, with the count going no higher than 5,000. Despite its name, the field that reports it is `chats_count`.